**Q: What identifier and timestamps does Terraform give back for an Anthropic spend limit?**

The `anthropic_beta_spend_limit` resource exposes three read-only attributes for this. `id` is the spend limit's unique tagged ID, which has the form `spl_...`. `created_at` is the RFC 3339 datetime at which the limit was created, and `updated_at` is the RFC 3339 datetime at which it was last modified. All three are Strings that you read rather than set. To bring an existing limit under Terraform, the import command takes a spend limit ID:

```shell
terraform import anthropic_beta_spend_limit.example_beta_spend_limit '<spend_limit_id>'
```